**Reconciling List User Activity with and without `project_id`**

*Analyst here. For one user and day, chat `message_count` differs between my filtered and unfiltered queries, and the filtered one is bigger. Which is wrong?*

Possibly neither. Under the Claude Enterprise Analytics API project fix scheduled for November 24, 2026, List User Activity filtered by `project_id` was to count most project chat messages that had been missed. Without the filter, some of those messages count in `chat_cowork_unified_metrics.sessions.message_count`, so a user's chat `message_count` can be higher with the filter than without it. Filtered results could shift in other ways too: a higher `distinct_conversation_count`, a later `last_activity_date`, and more users. The fix applied to data for November 20, 2026 (UTC) and later.